# When a Turn Stops at a Limit: Managed Agents on Amazon Bedrock

Not every `session.error` event in a Managed Agents session on Amazon Bedrock reports a failed request. The beta List Events endpoint, `GET /anthropic/v1/sessions/{session_id}/events`, can return two error objects that mean the turn reached a ceiling.

The first is `BetaManagedAgentsToolUseLimitReachedErrorObject`, which covers two separate limits. One counts tool-use rounds, where a round is a single model response that calls tools together with the running of those tools. The other counts back-to-back model responses that each ask for one tool call and are cut off by the model's output or context limit before the call is complete. None of those unfinished calls is executed. The error's `message` says which of the two limits applied.

The second is `BetaManagedAgentsCompactionLimitReachedErrorObject`. Compaction is the summarization of a session's context. This error appears when compaction has happened the maximum number of times in a row while the model produced neither a message nor a tool call.

Both errors lead to the same outcome. The thread goes idle with `stop_reason: retries_exhausted`, and a child thread then terminates. The next `user.message` begins a new turn. There are two variations: in a session with `async_tools` enabled, the thread can remain `running` first, and a thread can go idle with `requires_action`, without terminating, when a tool call is still waiting on the client.

Four session-level status events give these errors their context:

| Event | Meaning |
|---|---|
| `session.status_running` | The agent is working. |
| `session.status_idle` | The agent has paused and awaits user input. |
| `session.status_rescheduled` | The session is recovering from an error state and is rescheduled for execution. |
| `session.status_terminated` | The session has ended, through an error or through completion. |